**Failing requests from an expired certificate copy (MCP tunnels, Claude Enterprise)**

Requests through a Claude Enterprise MCP tunnel on several Docker Compose hosts fail once a host's copy of the server certificate expires. Prevent this with an alert on the expiry date of every host and by copying each new certificate over. A setup-issued certificate is renewed roughly every 60 days, and hosts added later don't perform that renewal. It takes place in one location only, the first host, which is the one that ran setup.